**Am I right that the `photo-restoration` part of the Photo Restoration plugin is meant for everyday requests like "restore old photos," and hands back a file?**

Yes on both counts. In the Claude marketplace listing for the Photo Restoration plugin, the `photo-restoration` component is described as being for use whenever a person asks for a restored photo. The description gives three sample requests: "photo restoration", "restore old photos" and "repair damaged photo". It introduces them with "things like", so they read as examples and not as a fixed list of required phrases. As for the output, the listing says the component delivers the restored photo as a finished file with Photo Restoration by MegaScenes.